Acme's tooling group keeps its Claude Code add-ons in a GitHub repository, and Mei has been messaging the address to each new teammate along with a plea to turn on the formatter.

The team's committed `.claude/settings.json` can register that repository as a plugin marketplace and enable a plugin from it:

```json
{
  "extraKnownMarketplaces": {
    "acme-tools": {
      "source": {
        "source": "github",
        "repo": "acme-corp/claude-plugins"
      }
    }
  },
  "enabledPlugins": {
    "code-formatter@acme-tools": true
  }
}
```

`extraKnownMarketplaces` registers the marketplace under the name `acme-tools`, and `enabledPlugins` turns on `code-formatter` from it.

Two steps remain for each teammate. The marketplace entry takes effect only after that person trusts the folder itself, not only a parent folder. A plugin from an external source such as a GitHub repository also still needs each person to install it once.